**Q: I remember that one failed login refresh kills Remote Control in Claude Code. Is that still true if the login service is just down?**

Not from v2.1.238 on. When Claude Code asks the login service to refresh your saved claude.ai login and hears nothing back, Remote Control stays up. "Nothing back" covers three cases: the service is unreachable, the request times out, or the service fails without rejecting your login. Claude Code retries the refresh for as long as the connection's current short-lived credential remains valid. Only if the service is still silent when that credential expires does Claude Code stop Remote Control, and it then reports `OAuth token refresh failed`.